The Lawve AI plugin for Claude gives access to a curated library of legal AI skills, each one covering a specific legal workflow. Its Claude marketplace listing says who writes those skills: practicing lawyers, in-house counsel and legal technologists. The listing accordingly describes the skills as "expert-written" and calls their instructions "practitioner-authored".